**Can I move all my Amazon Bedrock calls to Claude API version 2026-10-21?**

Some of our Bedrock traffic still goes to a Claude 4.6 model. I assumed the new API version works for every model.

**Answer:** On Amazon Bedrock it does not: `2026-10-21` is offered only for Claude 4.7 and later models. Calls to any model numbered 4.6 or lower need to keep the API version they use now. If those calls go through an Anthropic SDK, remain on your current SDK version. If you set the API version yourself, continue sending the value you send today. To bring that traffic onto `2026-10-21`, switch it to a Claude 4.7 or later model first, and then change the API version.